The ad-manager skill in Anthropic's Small Business plugin tells Claude to draft three variants for every ad slot and to state the single thing each one tests. Variant A tests the offer, meaning what is being promised. Variant B tests the angle, the reason to care, which is usually a different pain. Variant C tests the format, such as a question versus a statement, or short versus specific.